Which sync method suits a Zoom Virtual Agent knowledge base depends on where the content lives. Crawlable documentation calls for web sync, while content held in an external CMS (content management system) calls for a custom API connector that performs pull/push synchronization. The sync should be run again on the cadence at which content is released. The partner-built Zoom plugin for Claude, in the anthropics/knowledge-work-plugins repository, gives this guidance in its virtual-agent skill as the knowledge-base sync pipeline scenario.